**Q: I saw a HubSpot URL with `0-3` where I expected an object name. That's just another way of writing `deals`, right?**

Correct. `0-3` is the object type ID for deals, and HubSpot object type IDs are interchangeable with names in the URL, so `/crm/v3/objects/0-3` and `/crm/v3/objects/deals` address the same type. The hubspot-api skill's reference in Anthropic's claude-tag-plugins repository gives these IDs:

| Object | ID |
|---|---|
| contacts | `0-1` |
| companies | `0-2` |
| deals | `0-3` |
| tickets | `0-5` |
| products | `0-7` |
| line_items | `0-8` |
| quotes | `0-14` |
| communications | `0-18` |
| feedback_submissions | `0-19` |
| tasks | `0-27` |
| notes | `0-46` |
| meetings | `0-47` |
| calls | `0-48` |
| emails | `0-49` |
| leads | `0-136` |